A university research office wants staff to type a question and see which sponsorship agreements matter most. The technique that fits is summary indexed documents, an advanced form of retrieval-augmented generation (RAG). It takes two steps: Claude writes a concise summary of each document in the corpus, then ranks each summary's relevance to the query.

In this Python sketch, `client` is a Claude API client, `agreements` is a list of document texts, and `query` is the staff question.

```python
def ask(prompt):
    response = client.messages.create(
        model="claude-opus-5-6",
        max_tokens=16000,
        messages=[{"role": "user", "content": prompt}],
    )
    return next(block.text for block in response.content if block.type == "text")


summaries = [ask(f"Summarize this agreement concisely:\n{a}") for a in agreements]
numbered = "\n".join(f"{i}: {s}" for i, s in enumerate(summaries))
ranking = ask(f"Rank each summary by relevance to the query.\nQuery: {query}\n{numbered}")
print(ranking)
```

Compared with traditional RAG methods, this ranks documents for retrieval more efficiently and uses less context.